Something in a plant-identification app may be calling Claude in a loop, and at 15:10 UTC its developer wants this afternoon's token counts. A daily query shows nothing after midnight.

The quickest numbers on Claude Platform come from a legacy Admin API report, `GET /v1/organizations/usage_report/messages`, called over raw HTTP with `bucket_width=1h` or `bucket_width=1m`. It trails real time by about 30 minutes, whereas the beta Usage and Cost Analytics API typically takes up to 4 hours and sometimes 24.

A bucket is reported only once it has closed, so the hour from 15:00 to 16:00 is still missing at 15:10, and `1m` gives a closer view. With `1d` the report ends at the last UTC midnight, which explains the empty afternoon. Console organizations and Claude Models on Google Cloud (Anthropic managed) have this report; Claude Platform on AWS does not.